Attendee actions that a host performs for a Zoom Events event or session can be listed or updated, and the two operations have separate classic OAuth permissions. Listing them, at event level or session level, is associated with `zoom_events_attendee_actions:read` and `zoom_events_attendee_actions:read:admin`. Updating them at either level is associated with `zoom_events_attendee_actions:write` and `zoom_events_attendee_actions:write:admin`. The Zoom plugin in `anthropics/knowledge-work-plugins` keeps this mapping in its classic scopes reference.